`/post` is a command in the JuzPost - Social Media Scheduler plugin for Claude. It takes a short brief, then drafts and schedules one social media post with JuzPost. The command includes confirmation before the post is scheduled. It is one of two commands in the plugin; the other, `/queue`, shows scheduled, failed and draft posts.